**Zoom Video SDK for Windows: streaming, messaging and collaboration**

The Zoom Video SDK for Windows goes beyond session handling and raw media, according to the `video-sdk/windows` skill of the partner-built Zoom plugin for Claude. It can stream live to RTMP endpoints such as YouTube. Inside a session it offers chat and command channels, and live transcription, meaning real-time speech-to-text. Subsessions supply breakout room support, and the SDK also has whiteboard features and annotations on screen shares. For .NET applications, C# integration comes through a C++/CLI wrapper.